**Which settings a Terraform-managed agent can leave out**

A system prompt, tools, skills, MCP servers and multiagent orchestration can all be added to a Claude Managed Agents agent in Terraform, but none is mandatory. They map to the arguments `system`, `tools`, `skills`, `mcp_servers` and `multiagent`. Five further optional arguments cover the rest: `description`, `metadata`, `execution_identity`, `betas` and `deletion_protection`. Together these ten make up the optional part of the schema for `anthropic_beta_agent`, a resource of the Anthropic Terraform provider.